`client.beta.agents.create` in the Python SDK creates a Claude Managed Agents (beta) agent, and its `multiagent` argument can attach an advisor, a model that the session's primary thread consults mid-turn for guidance. Here `claude-sonnet-5` does the work, `claude-opus-5-6` advises, and the system prompt says when to consult. The `multiagent_20261001` type and advisor models are unavailable on Amazon Bedrock.

```python
agent = client.beta.agents.create(
    name="Backend engineer",
    model="claude-sonnet-5",
    system="You implement backend features end to end. Consult the advisor before major backend design decisions.",
    multiagent={
        "type": "multiagent_20261001",
        "advisor": {"type": "enabled", "model": "claude-opus-5-6"},
    },
)
print(agent.id)
```